Reading files through Resources, with directory reading defined as an optional capability, is already part of a published Model Context Protocol extension. Filesystem write operations, such as the create, update and delete that the Filesystems Working Group plans to define, are not something it relies on. The extension in question is the Skills extension, from the Skills Over MCP Working Group.